Every flagged message in a Claude batch moderation reply comes with its own ID, categories and explanation, so assessing many messages in one API call can lead to longer responses. To make such responses fit, a developer might need to raise `max_tokens` in the request. How high it makes sense to go depends on the model in use, because the relevant figure is the maximum number of tokens that model can output. Anthropic lists that figure in the "All models" table of its documentation.